**Once the video looks good, can my Claude agent go straight to uploading?**

*I figured that inspection was only about picture and sound. If those pass, the agent should just post, right?*

There is one more check that you can add first. A video creation agent's system prompt can instruct Claude to look at the files themselves before it tries to upload them:

```
Check file sizes and formats before attempting uploads
```

This counts as an environment inspection step, meaning a step in which Claude observes its environment rather than acting blindly. It comes before the upload attempt and, like the other inspection steps, helps Claude catch errors early. After the upload, the agent might also need to confirm that posting to the social platform succeeded.